**Q: Pushed `modelPricing` to our Claude Code users. How do I know it took effect?**

Open a Claude Code session that has received your organization's managed settings and run:

```text
/usage
```

Look at the Session block, which summarizes the current session's token usage. When the contracted rates from `modelPricing` have loaded, the `Estimated cost` line includes the note `at your organization's configured rates`.

The check only means something in a session that the managed settings have reached, so confirm that first if the note is absent. Check the version as well, since `modelPricing` needs Claude Code v2.1.242 or later.